A Claude Tag federated connection, which lets Claude authenticate to your gateway, AWS role, Google Cloud identity, or authorization server with a short-lived token, is confirmed with a live request. Go to one of the Slack channels where the connection has been applied and ask Claude to make a small request to the connected system. Then look in two places: Claude's reply in the channel, and the logs of the system that should have received the call.